# Worked example: sizing a dashboard tree in a Claude Code mod

A Claude Code mod draws by returning a tree of elements from its `ui.render` hook. Suppose a mod wants three heat maps, a log excerpt, and a link in one tree.

**Heat maps.** One `Raster` can be 512 columns by 256 rows at most. Its cell count is `columns` times `rows`, so a full-size one uses 131,072 cells. A tree allows 262,144 cells, which two full-size rasters fill exactly. Three come to 393,216, and a tree over the cell limit isn't drawn. At 512 by 128 each, the three total 196,608 and fit.

**Structure and images.** The tree also isn't drawn if it passes 32 nesting levels below the root element, 20,000 elements and text children, or 2 MiB of PNG or RGBA bytes across its `Image`s. Rows stacked above the prompt add their elements, cells, and image bytes together against these same limits. Single elements have caps too: 255 columns and 255 rows for an `Image`, 131,072 characters for an `Svg`'s `source`, and eight numbers for a `Shader`'s `values`.

**The log.** With 150,000 characters of text in the tree, only the first 100,000 are drawn. On v2.1.326 or later, prop values also count toward a check that refuses anything `nested more than 100 lists and objects deep` or with `more than 1000000 values once written out`.

**The link.** A 3,000-character `href` makes the `ui.render` hook fail, because a `Link` allows 2,048. The hook also fails past 10,000 characters in a `Code`'s `language` or `path`, a `Select` option's `value`, or a `Client`'s `module`.